"Native Video SDK Multi-Platform Delivery" is a use-case guide in the Zoom plugin, a partner-built Claude plugin for planning, building, and debugging Zoom integrations. The plugin lives in Anthropic's knowledge-work-plugins repository on GitHub. The guide's stated goal is to "ship one product experience across Android, iOS, macOS, and Unity while keeping token auth, session behavior, and upgrade policies aligned." It covers which skills to chain, a recommended delivery model, failure modes to plan for, and a checklist of outputs.